**Why Claude Code waits for `Enter` after a long sleep**

Roughly 30 minutes of computer sleep is the dividing line. If a claude.ai usage limit resets during a sleep longer than that, Claude Code holds the paused task until you press `Enter`, and the `Notification` hook matcher that fires is `quota_auto_resume_stale`. A shorter sleep leads to an automatic continuation, reported as `quota_auto_resume_fired`. Both matchers are available from Claude Code v2.1.234, and a hook on the stale type tells you a keypress is needed.